**`CLAUDE_CODE_MCP_AUTO_BACKGROUND_MS`**

Set to `0`, the environment variable `CLAUDE_CODE_MCP_AUTO_BACKGROUND_MS` makes Claude wait for every Model Context Protocol (MCP) tool call until the call ends in an interactive Claude Code terminal session. That includes MCP tasks, the long jobs a server runs for a call. One place to set it is the `env` block of `settings.json`:

```json
{
  "env": {
    "CLAUDE_CODE_MCP_AUTO_BACKGROUND_MS": "0"
  }
}
```

While Claude waits, the wall-clock limit and idle timeout apply to the whole task.